Rajesh closes his browser tab on the MCP Inspector web client and notices that his stdio server process is still running. About a minute later it is gone. He wonders whether something leaked.

This is how the web backend is designed. It holds each connection open as a session, and a session can outlive the tab that opened it. When a tab closes or reloads, the backend keeps the session for 60 seconds. That window lets a page reload or an OAuth redirect pick the session back up. After the 60 seconds, the backend closes the session, and a stdio server process ends with it. The brief survival Rajesh saw was that waiting period, and the process's exit was the backend closing the session.